Code execution and file creation is the Claude apps setting that skills depend on, since skills (directories of instructions, scripts, and resources that Claude loads for specific tasks) run in Claude's code sandbox. On Free, Pro, Max, and Ultra plans, the user turns it on under Settings > Capabilities, at claude.ai/settings/capabilities. The label there can differ: the same setting can also be named Create and edit files. On Team and Enterprise plans, the corresponding switches are set for the organization instead.